**Q: I want to script some member management for our Claude Console organization, first from my laptop and later from CI. Is the `org:admin` token obtained the same way in both places?**

No, the route depends on who makes the calls. An access token with the `org:admin` scope manages a whole Claude Console organization, and there are two ways to get one.

On your laptop, you are a person at a terminal, so you sign in with the `ant` CLI, Anthropic's command-line tool, and request the `org:admin` scope.

For CI, check whether the platform running the job has an identity provider. If it does, use Workload Identity Federation (WIF). An admin sets this up by creating a federation rule that grants the `org:admin` scope to the job.